To save a setup step, the team behind an internal HR help desk bot reused an old Azure app registration. Their tokens now look different from the ones a sister team gets, and they do not know which settings to enter for Claude.

Workload Identity Federation exchanges a Microsoft Entra token for an Anthropic access token, and that Entra token is addressed to an app registration representing the Claude API audience. The registration determines the token version. With `api.requestedAccessTokenVersion: 2`, Entra issues v2.0 tokens. A reused registration that leaves `requestedAccessTokenVersion` unset gets v1.0 tokens instead.

Decoding a sample token and reading its `ver` claim settles the question. A value of `1.0` means the issuer URL, the Console wizard's **Token issuer** choice, the audience value and the client ID claim name all follow the v1.0 forms.